An operations engineer at a tutoring company is writing a runbook and needs to know how long each kind of Zoom API credential stays usable and what each one is meant for.

The Authentication Guide in the Zoom plugin (`partner-built/zoom-plugin` in Anthropic's `knowledge-work-plugins` repository) compares three methods. User OAuth 2.0 is for acting on behalf of users; its access token lasts 1 hour, and its refresh token, which is used to obtain new access tokens, lasts 15 years. Server-to-Server OAuth is for backend automation, and its tokens last 1 hour. JWT is marked deprecated, is listed for legacy integrations, and has a custom token lifetime. For the runbook, both OAuth methods therefore share a 1-hour access token, and only User OAuth 2.0 has a listed refresh lifetime.